A faculty member considering an AI tool for her clinic fears students will let it do their thinking and skip office hours.

The memo skill in the legal-clinic plugin of Anthropic's claude-for-legal repository lists four things it does not do. It does not write the analysis: it scaffolds the IRAC structure (Issue, Rule, Application, Conclusion) and flags gaps, and the student reasons through the application. It does not provide verified rules, since every rule statement is explicitly unverified until the student researches it. It does not reach conclusions; in the skill's words, "The C in IRAC is blank on purpose." Nor does it replace the conversation with the professor. The memo's Open Questions / Strategic section, which lists judgment calls, is the agenda for that conversation and not a substitute for it.